**Q: `fdrl_`, `wrkspc_`, a UUID... which ID goes in which key of the MCP tunnel chart's `values.yaml`?**

All three belong in the `api.wif` block, which configures Workload Identity Federation for programmatic access:

```yaml
api:
  wif:
    federationRuleId: "fdrl_..."
    organizationId: "00000000-0000-0000-0000-000000000000"
    # workspaceId: "wrkspc_..."
```

`federationRuleId` takes the federation rule's ID, which starts with `fdrl_`. `organizationId` takes your organization's UUID; the zeros above are a placeholder. `workspaceId` is conditional: set it to the `wrkspc_...` value when the tunnel is in a non-default workspace and the rule's service account is a member of that workspace. Otherwise it stays commented out. The Helm chart deploys MCP tunnels for Claude Platform, which are in research preview.